External systems reach a Claude Code session through a local process that bridges the two. Claude Code starts that process itself as a subprocess on the machine where it is running, and the two exchange messages over standard input and output (stdio). The process is an MCP server known as a channel server. This design is part of the channels research preview, which Team and Enterprise organizations have to turn on explicitly.